Linked billing is open to just one of the two client types in signing in with Claude (beta). That type is meant for apps with a back end, meaning a server you operate. The server presents a credential for the app: either a client secret made in the Claude Console, or a signed JWT (a client assertion, `private_key_jwt`) issued by an identity provider like Kubernetes, AWS, or Google Cloud. This type is called a confidential client.